An agent built on Claude repairs tangled formulas in customers' spreadsheets, working through many tool calls per job. Its developer stripped the opening instructions down to a few lines, and the cost per job barely moved.

For an agent, per-run cost can be bound by turn count and context growth, with the opener text playing little part. One measured cost-reduction experiment found exactly this: all of a dated opener's scaffolding was deleted and nothing was saved, because the number of turns and the growing context set the bill. The developer should stop assuming that the prompt holds the spend and look at telemetry from the eval runs, such as tool rounds, output tokens and realized thinking tokens per case. The experiment is one measured case, so the spreadsheet agent's own eval has to show whether the same limit applies.